A makerspace manager flashes M5Stack boards from a Debian workstation every week. The only way he has gotten past a serial port permission error is to run the whole setup as root, and he would like to stop doing that.

The m5-onboard skill (cwc-makers plugin) offers a fix that is applied once and lasts: add the user to the group that grants access to the serial devices.

```bash
sudo usermod -aG dialout $USER
```

He then has to log out and log back in, since the group change only takes effect for new sessions.

His current habit, `sudo python3 scripts/onboard.py ...`, does work as a one-off. The skill still calls group membership strictly better, because from then on pyserial, the Python serial library the scripts rely on, opens the port cleanly in user mode.